**Our Foundry deployment is called `team-opus-prod`. How is Claude Code supposed to know that's Opus 4.8?**

You tell it with a mapping. On Microsoft Foundry, Claude Code works out the model from the deployment name in your model variables, such as `ANTHROPIC_DEFAULT_OPUS_MODEL`. You have two ways to make that work. One is to name each deployment with its model ID, for example `claude-opus-4-8`. The other is to keep your own name and map the model to it with `modelOverrides`.

For your case, add this entry to `settings.json`:

```json
{
  "modelOverrides": {
    "claude-opus-4-8": "team-opus-prod"
  }
}
```

The model ID is the key and the deployment name is the value. With this in place, Claude Code knows that `team-opus-prod` serves Opus 4.8.